The `# Communicating clearly` block goes in the system prompt when Claude Fable 5.2 is asked for final reports or handoffs. Readers of those messages usually have not seen the files or tool calls behind long agentic work, so the block describes that reader and asks for messages that stand alone. It begins:

```text
# Communicating clearly
Write for an intelligent but low-context reader. The person reading has not seen your tool calls, your reasoning or the files you opened, and may be switching in from other work. Messages should generally be self-contained: the reader should understand what you mean without having to dig for other context.
```